**Q: I'm writing error handling for the Claude platform's workspace endpoints. When a request breaks a policy rule, what tells me which part of the request caused it, and can I hardcode the possibilities?**

In the Claude platform Workspaces API, look at the `WorkspacePolicyViolationErrorDetails` object. Its `error_code` is `"workspace_policy_violation"`, and its `field`, of type `WorkspacePolicyField`, names the request field that the broken rule applies to:

```json
{"error_code": "workspace_policy_violation", "field": "external_key_id"}
```

The one documented value of `WorkspacePolicyField` is `"external_key_id"`, but other values may be returned, so your code should cope with an unfamiliar string. The error has HTTP status 400 and means that the request breaks the organization's Workspace Policy. Its message says which rule was broken.